**Q: One of our long-standing contracted customers didn't match the EFS eligibility list. Is that a final no?**

Not necessarily, but you can't resolve it on your own. When a customer who has a direct agreement with you is missing from Anthropic's Enterprise Frontier Safeguards (EFS) eligibility list, raise them with your Anthropic account team.

While that's open, handle them as a customer without EFS. That remains their treatment until Anthropic approves them, however long the two of you have had a contract. The direct agreement is a requirement for eligibility, and it doesn't substitute for being on the list or for Anthropic's approval.